**`enforceAvailableModels` on Google Cloud's Agent Platform**

`enforceAvailableModels`, placed in managed settings, restricts Claude Code's startup model checks and their fallback to the models that your `availableModels` allowlist permits. It needs Claude Code v2.1.287 or later. Each list entry is compared with the model ID the checks would send to Agent Platform (formerly Vertex AI), so the entries should be written as those IDs. This configuration allows Opus 4.8 and Sonnet 4.6:

```json
{
  "availableModels": ["claude-opus-4-8", "claude-sonnet-4-6"],
  "enforceAvailableModels": true
}
```